**Knowing when a subagent's turn is over**

*I break out of my subagent stream as soon as the first full `agent.message` lands. A colleague says that's not the real finish line in Claude Managed Agents. What is?*

Your colleague is right. A buffered `agent.message` is emitted when the model request that produced it completes, which doesn't tell you that the turn has ended. On a session thread stream in the Managed Agents beta, wait for `session.thread_status_idle`. That event is emitted when the thread's turn completes and the thread goes idle. In Python:

```python
for event in stream:
    match event.type:
        case "session.thread_status_idle":
            break
```

The name differs by stream. A preview loop reading the session-level stream breaks on `session.status_idle`, so match the exit event to the kind of stream you opened.